Moving a workload from the Claude API to Claude Platform on AWS does not take away Claude's ability to run code in a sandboxed container, and neither does a move to Microsoft Foundry (hosted on Anthropic) or Claude Models on Google Cloud (Anthropic managed). All four platforms provide the capability through the Messages API, for all models. The feature is the code execution tool. Claude Haiku 4.5 accepts all three current tool versions but lacks REPL state persistence and programmatic tool calling.